A business school student is writing a case study on AI coding tools in large companies. She has productivity figures from Spotify but cannot judge them without knowing how many people write software there.

The headcount appears in the Office Hours interview that Boris Cherny, creator of Claude Code at Anthropic, held with Niklas Gustavsson, Spotify's Chief Architect and VP of Engineering. Cherny remarked that the engineering organization was very big, in the thousands, and Gustavsson answered: "Yeah, it's 2,900 engineers."

That figure gives scale to his other statements in the same conversation, such as roughly 4,500 production deployments a day. It also led directly to Cherny's next question, about how an organization of that size measures return on investment. In her case study, the student should attribute the 2,900 to Gustavsson as of that interview.